Oluwaseun wants to contribute to the Model Context Protocol (MCP) and asks how the project is run. Several Specification Enhancement Proposals (SEPs), the documents that propose major MCP changes, address that. These all have status Final:

- SEP-932: MCP governance (created 2025-07-08)
- SEP-994: shared communication practices (2025-07-17)
- SEP-1302: working groups and interest groups (2025-08-05)
- SEP-1850: PR-based SEP workflow (2025-11-20)
- SEP-2085: governance succession and amendment procedures (2025-12-05)
- SEP-2148: contributor ladder (2026-01-15)
- SEP-2149: group governance and charter template (2025-01-15)
- SEP-2484: require conformance tests for Standards Track SEPs to reach Final status (2026-03-27)

SEP-1302 is typed Standards Track, and the other seven are Process proposals. Each opens at `/seps/<number>` on the MCP docs site, so Oluwaseun can begin with `/seps/932` and `/seps/2148`.